Kofi runs a bike-rental app whose agent checks availability at dozens of docks. He wants Claude to loop over the docks in code and read only the summary, and he needs to know what to change in his tool list.

Programmatic tool calling in the Claude Messages API does this. He adds the code execution tool, which runs Claude's script in a container. Then each tool the script may call gets an `allowed_callers` field naming the code execution tool at version `code_execution_20260120` or later. In Python, with `MY_TOOL` as his existing tool definition:

```python
TOOLS = [
    {"type": "code_execution_20260120", "name": "code_execution"},
    {**MY_TOOL, "allowed_callers": ["code_execution_20260120"]},
]
```

Two changes remain: sending the container's ID back with tool results, and describing each tool's result shape. As of October 2026, tools marked `strict: true` aren't supported. Claude Haiku 4.5 doesn't support the feature.